**Q: I set `data_residency` on an `anthropic_beta_workspace` a while ago. My understanding is that deleting those lines now leaves the current settings alone instead of resetting them. Is that right, and what are the defaults anyway?**

You have it right. With the Anthropic Terraform provider, removing `data_residency` from the configuration of an `anthropic_beta_workspace` keeps the current value.

The defaults for when the argument is omitted are three values: `workspace_geo: "us"`, `allowed_inference_geos: "unrestricted"` and `default_inference_geo: "global"`. The first is the geographic region for workspace data storage, the second lists the permitted inference geos (where "unrestricted" allows all of them), and the third is the inference geo applied when requests omit the parameter.